**`--load-subscribe` in MCP Inspector load testing**

`--load-subscribe <uri>` switches a Model Context Protocol (MCP) Inspector load run from timing requests to timing notifications. The Inspector opens as many sessions as `--load-subscribers` specifies, with `1` as the default, and subscribes every one of them to the resource at `<uri>`. It then measures how `notifications/resources/updated` messages reach those subscribers. This covers something request latency leaves invisible: the server's cost of fanning an update out to many subscribers and the time each subscriber waits for it.